**Bug report: outcome history view miscounts passes and crashes on early cancels**

*Component:* internal history view for Claude Managed Agents sessions that use outcomes (beta, header `managed-agents-2026-04-01`). An outcome is a task with a rubric that a grader evaluates.

**Defect 1: the first grading pass is labeled "Pass 0".** The view prints `iteration` directly from events like this one, which is emitted when the grader starts on one iteration loop:

```json
{"type": "span.outcome_evaluation_start", "id": "sevt_01def...", "outcome_id": "outc_01a...", "iteration": 0, "processed_at": "2026-03-25T14:01:45Z"}
```

The field is a 0-indexed revision counter, so `0` is the first evaluation and `1` follows the first revision. Fix: add one for display.

**Defect 2: crash when a user cancels right away.** The view assumes that each `span.outcome_evaluation_end` follows a start event. End events have two triggers, though: the grader completing one iteration's evaluation, and an interrupt while an outcome is active. The second can occur before any evaluation has begun. The `result` is then `interrupted`, and `outcome_evaluation_start_id` is an empty string because no `outcome_evaluation_start` fired. Fix: skip the lookup when the string is empty.

**Defect 3: detail is dropped.** Only `result` is stored. The end event also offers `explanation`, the grader's text, and `usage`, with `input_tokens`, `output_tokens`, `cache_creation_input_tokens` and `cache_read_input_tokens`. Fix: store both.

**Defect 4: the polling fallback shows "unknown status".** When it is not listening on the stream for end events, the view polls `GET /v1/sessions/{session_id}` and reads `outcome_evaluations[].result`. It recognizes completed values such as `satisfied` but rejects `pending`, `running` and `evaluating`, which the field reports until an evaluation completes. Fix: show those three as in progress.